**Which Terraform settings control retention in an EFS bucket, and what are the limits?**

Two variables in the Enterprise Frontier Safeguards (EFS) Terraform file set it. `transcripts_expiry_days` accepts 1 to 28 and defaults to 28; keep that default unless Anthropic gives you another number. After a transcript expires, it becomes a noncurrent version, which expires 3 days later.

`review_expiry_days` accepts 1 to 9999 and defaults to 2555, about 7 years. Its count starts when a review file is written or replaced. Review summaries follow whichever of the two values is shorter, so with both defaults a summary expires after 28 days.